**If I don't write a rule for something in Claude Code, is it automatically blocked?**

No. Permission rules in Claude Code do three jobs for specific actions: they pre-approve an action, deny it, or require your approval before it runs. An action that matches none of your rules is not blocked by default for that reason. It can still run, depending on settings such as the session's permission mode, which is the setting that controls how Claude Code approves tool calls. If there is an action you never want to happen, write a deny rule for it, for example `Bash(rm *)`, and don't count on the absence of an allow rule to stop it.